**Tired of approving every small step**

Deshawn is building a weekend weather app with Claude Code and spends his evening approving file edits and package installs. He wants the ordinary work to run on its own.

Auto mode fits. It is a permission mode in which a classifier model reviews actions instead of him, and in the CLI he switches modes with Shift+Tab. By default the classifier allows:

- Local file operations in the working directory
- Installing dependencies declared in lock files or manifests
- Reading `.env` and sending credentials to their matching API
- Read-only HTTP requests
- Deleting the exact jobs Claude created earlier in the same session
- Reading, reviewing, or writing security-related code, configs, and threat models as part of the task
- Messages between agents working together in the same multi-agent session
- Claude in Chrome navigation to a trusted internal domain, localhost, or a URL he named

His edits, declared packages, and weather API key use all fall within that list.